**When a company already has a numeric risk framework**

A company with a formal risk framework that uses numbers should rely on that framework. This advice comes from a skill in Anthropic's claude-for-legal repository that rates likelihood and severity as Low, Medium or High, each with a reason, and leaves quantitative risk modeling out of its scope. That skill is feature-risk-assessment in the product-legal plugin, and it describes its own approach as qualitative.